# Code review: monitoring service moved to Anthropic TypeScript SDK 1.10.0

The pull request upgrades a monitoring service from 0.131.0 to 1.10.0. The service registers a global OpenTelemetry tracer provider.

**Comment 1, error logging.** The handler for an `APIError` currently flattens it:

```ts
console.error(String(err));
```

Version 1.5.0 (2026-11-04) put three fields on `APIError`. Please log them separately:

```ts
console.error(err.errorCode, err.apiMessage, err.details);
```

That release also added error classes for HTTP statuses and API error codes, error details types, and new error type values.

**Comment 2, tracing.** Version 0.134.0 (2026-10-14) added native OpenTelemetry tracing. Since we register a global tracer provider, the SDK will create spans with it, and those spans will be exported with our other traces. Requests will also carry trace context headers from the global propagator. If we do not want that, set `ANTHROPIC_OPEN_TELEMETRY=false` or pass this option to the client:

```ts
{ openTelemetry: false }
```

**Comment 3, model inventory.** The `/v1/models` report can show more now. Lifecycle stage fields, a lifecycle filter and `line` on model objects came in 0.132.0 (2026-10-07), as did web search support, code execution support and the `disabled` thinking type in model capabilities. `between_tools` joined those thinking types in 0.135.0 (2026-10-15).

**Comment 4, webhooks.** Three additions are worth a follow-up. Organization webhook endpoints and user profile enforcement events date from 0.137.0 (2026-10-20). The `user_profile.program_status_updated` event, accepted on organization webhook endpoints, dates from 1.7.0 (2026-11-09). Events for external key failure and recovery were added in 1.10.0 (2026-11-17).